# How to Keep a Skill Next to Your Code

Suppose your team uploaded a `release-notes` custom skill through the Skills API and now wants it in the GitHub repository it describes. Claude Managed Agents (beta `managed-agents-2026-04-01`) supports this. A skill is a filesystem-based package of expertise described by a `SKILL.md` file.

1. **Check the sandbox type.** Repository skills load only in cloud sandboxes. Self-hosted sandboxes don't support the `github_repository` resource, so they cannot load skills this way.

2. **Reuse the file.** A `SKILL.md` in a repository follows the same format as one in an uploaded custom skill.

3. **Commit it to the right place.** The skill needs its own directory, exactly one level under `.claude/skills` at the repository root:

   ```
   .claude/skills/release-notes/SKILL.md
   ```

   Discovery skips a bare `.claude/skills/SKILL.md`, deeper paths such as `.claude/skills/tools/code-review/SKILL.md`, and any `skills/` folder outside `.claude`. It also skips a `.claude/skills` inside a package subdirectory, although those skills can still surface when the agent reads files under that subtree.

4. **Start a new session with the repository mounted** through `github_repository`. The scan happens once, as the session starts, against the resource's `checkout` branch or commit, or the default branch if there is none. Later pushes aren't picked up, and a repository added to a session that is already running isn't scanned.

5. **Expect two copies if the old one is still attached.** When a repository skill has the same name as an entry in the agent's `skills` array, or as a skill from another mounted repository, both remain available, and each is announced with its own path.

Anyone with commit access can change the skill, and it loads with no review step, so mount only repositories you trust.